The lead developer of a small startup felt her AI coding tools were saving less time than conference talks from large companies suggested. She wondered whether her team was an outlier.

Anthropic's 2026 State of AI Agents Report suggests the pattern was common. Startups and SMBs (small and mid-sized businesses) reported time gains from AI coding agents less often than larger organizations in every activity the survey covered. For code generation, 40% of startups and SMBs reported gains, against 63% of mid-market companies and 62% of enterprises. For codebase navigation, the figures were 35%, 53% and 56%. Even research and documentation, the activity where startups and SMBs most often reported gains at 49%, trailed mid-market companies at 62% and enterprises at 57%.